**Q: We maintain a large C++ codebase. I assume Anthropic's security guidance says we have to rewrite all of it in Rust?**

No. "Preparing your security program for AI-accelerated offense" states that existing C/C++ code does not need to be rewritten, although Anthropic adds that AI-assisted rewrites are increasingly viable. The recommendation targets new work: prefer memory-safe languages for new code, and require a justification for new C/C++ code. Anthropic's reason is that a large share of severe vulnerabilities are memory-safety bugs that do not occur in Rust, Go, or managed runtimes. The article also notes that CISA, the NSA and the NCSC have published useful roadmaps.